A copywriter has left a marketing agency, and Tomás, who looks after the agency's software accounts, removed her from its Claude Team plan. For several days he has been checking the company card statement for money coming back, and nothing has appeared.

No money is on its way. Removing a member from a Claude Team plan does not produce an immediate credit or refund. The seat that the departing member held becomes available to assign to another member. This holds whether the organization is billed monthly or annually: on an annual plan a seat freed during the subscription year can be reassigned, and on a monthly plan a seat freed in the middle of a cycle can be reassigned. Tomás can stop watching the statement and assign the open seat to the copywriter's replacement or to another colleague who needs Claude.